**`gpresult` for the Log on as a service right**

`gpresult` writes a report that shows which Group Policy Object sets **Log on as a service** on a Windows device, the right that the group behind Claude Desktop's virtual machine needs. Run it in an elevated Command Prompt and open `gpresult.html` from the current folder:

```
gpresult /scope computer /h gpresult.html
```

Arm64 devices need a different command, since only the copy of `gpresult` in `SysWOW64` works with `/h` on Arm64 versions of Windows. Afterward, open `gpresult.html` from the `%USERPROFILE%` folder:

```
%windir%\SysWOW64\gpresult.exe /scope computer /h "%USERPROFILE%\gpresult.html"
```